Kept, dropped, can't tell, not tried: these four labels are the complete set of outcomes for a lever (a candidate change) in an eval-based latency-optimization search on a Claude API workload. No fifth label exists, and a lever never holds two at once. A lever that was skipped takes the last label along with the reason for skipping it. The chosen label goes in the lever's row of the search's options table, under the column named Status.